**Does a 529 mean my output schema is broken?**

*I got `overloaded_error` right after attaching a JSON schema to a Claude API request, so I've started deleting fields to find the bad one.*

Put the fields back. With structured outputs, the API compiles a JSON output schema before Claude runs, and a request can return 529 `overloaded_error` while the API is busy compiling schemas. The right response is to retry later. Unsupported schema features and excessive complexity are reported as 400 errors, not 529.

If you call through Amazon Bedrock or Claude Models on Google Cloud (Google managed), a 529 can also mean your organization used up its share of compile time. In that case, retry later or send fewer different schemas. Some rules and limits differ on Claude 5.5 and earlier models.